# Troubleshooting: Claude logins fail after OneLogin provisioning

**Applies to:** Claude Enterprise plans and eligible Console organizations that use OneLogin for SAML single sign-on (SSO) and for SCIM provisioning, the feature that creates users in Claude from OneLogin.

**Symptom:** provisioning has run, but people get login failures when they sign in to Claude through OneLogin.

**What to suspect:** an SSO/SCIM email mismatch. SAML and SCIM must send the same email value for a person.

**Checks, in order:**

1. **Inspect the SAML mapping.** In the Parameters tab of the Claude app in OneLogin, there should be a field with Field name `email` and Value `Email`, which is OneLogin's Email field for the person.
2. **Compare it with the SCIM mapping.** SCIM has to draw on that same Email field. Look at the email attribute under Entitlements in the Provisioning tab, and correct it if it points to a different OneLogin field.
3. **Confirm that the accounts exist.** The OneLogin provisioning activity log shows whether people were created in Claude.
4. **Test a real sign-in.** Have a test user complete SSO login. A correct setup lands the user in your organization's workspace.

**If the failure persists:** contact the Claude Support team. Send two things with the request: your OneLogin domain and a screenshot of your SAML configuration.